A team adds the beta header `server-side-fallback-2026-07-01` to its calls, and refused requests still come back refused. The header does nothing alone. Retrying on another model happens when three things hold: the `beta/messages/create` request includes `fallbacks`, a safety classifier refused it, and the refused call is that request itself, not a model call made inside one of the team's tools. The feature is server-side fallback, offered in beta on Claude Models on Google Cloud (Anthropic managed) and on the Claude API.